**Getting routine questions answered without a tag**

Sofia, a release engineer, fields the same deployment questions every week in her team's Slack channel. Newer teammates forget to tag Claude, so she pinned a note begging them to do it. Few people read the note.

Claude Tag can take a standing instruction instead. To have Claude answer more kinds of untagged messages in a channel that uses the default **Respond automatically** option, she tells it which kinds, in that channel, and asks it to remember:

```
@Claude remember for this channel: answer questions about the deploy process without waiting to be tagged
```

Claude saves the instruction to channel memory, one of the inputs it uses when deciding what to do with each channel message. The instruction applies to everyone's messages in that channel, so her teammates don't need to set anything up.